# Worked example: a possible grant loss, charted in Claude chat

An executive director may lose a major grant and needs a clear picture for the board. In a chat in the Claude app, the director types:

> We might lose our $400K federal grant next year. Current budget is about $2.1M: Roughly 60% programs, 25% ops, 15% fundraising. Show me three scenarios side by side: We lose the grant, we stay flat, it grows a bit. I want to flip between dollars and percentages, and if I click a scenario give me the one-line version of what it actually means.

**First result.** In this example Claude draws three stacked bars: Grant Lost at $1.70M, Stays Flat at $2.10M as the base case, and Modest Growth at $2.35M. Each is split into programs, operations and fundraising. The proportional cut to programs already carries a flag, because shrinking categories are marked. Clicking a scenario brings up one sentence below the chart on its operational meaning.

**Adding a constraint.** The response also offers follow-up buttons, one to hold fundraising flat and one to show a two-year taper, meaning a loss spread over two years. Organizations rarely cut every line evenly, so the director reruns the grant-loss case, called Scenario A:

> Rerun Scenario A but hold fundraising at the current dollar amount. Show me where the extra cut goes and rewrite the one-liner.

With fundraising pinned, the gap is redistributed across the remaining categories, which exposes where the pressure falls.

**Adding time.** Finally the director asks what happens if half the grant goes in year one and the rest in year two, and has Claude redraw Scenario A across both years. A gradual loss looks different from a single drop and can alter the judgment about what the organization can survive.